**Q: I'd rather not write and maintain the tool-calling loop myself. Does Anthropic offer anything that runs it for me?**

Yes, managed agents are the option for that. They run the same agent loop for you on Anthropic's infrastructure.

The agent loop is the cycle you would otherwise code against the Claude API: send messages with tools available, run any tool Claude requests, feed the result back, and stop when the stop reason is anything but `tool_use`. When you build it yourself, you own that loop while Claude does the reasoning. Choose managed agents when you don't want to own the loop.